**How risk detection email works on a self-hosted Claude Managed Agents server**

Self-hosted Claude Managed Agents is available on request, and you ask for access by contacting your Anthropic account team. Someone who belongs to a Claude Console organization that already has access can sign in to the Claude Console and switch to that organization.

Risk detection, a feature of the self-hosted server, sends email on two occasions: when a daily check finds new high-risk sessions, and when it pauses an agent. The server delivers those messages through an SMTP server that you connect it to. This is a one-time job done on the server, and it comes before you turn risk detection on.

Two prerequisites apply. The first concerns the software: you need a release of self-hosted Claude Managed Agents that includes risk detection, so upgrade every server before you touch the mail settings. The second concerns the mail system. The SMTP server has to offer STARTTLS and present a certificate that your server trusts, which may be one issued by your own certificate authority once you have configured that trust. Your server also needs a direct path to the SMTP server on port 587, unless you set a different port with `mail.port`.

Delivery follows a single list. Each alert goes to every address in `mail.recipients`, and the people on that list can see each other's addresses. A team that lists `alerts@example.com` and an on-call engineer's address should therefore expect both to receive all alerts, with both addresses visible on each message.